**Q: I'm fussy about my terminal! In Claude Code, can I lose the "Cooked for" line and the spinner tips, and see more of the thinking? Anything else like that?**

Each of those has its own key:

- `showTurnDuration` can hide the "Cooked for" duration shown after each response.
- `spinnerTipsEnabled` can hide the tips in the spinner while Claude works.
- `showThinkingSummaries` gives you summaries of Claude's thinking instead of a collapsed stub.

One more you may like is `showClearContextOnPlanAccept`, which shows a "clear context" option on the plan accept screen.

All four work in any Claude Code settings file: user (`~/.claude/settings.json`), project (`.claude/settings.json`), local (`.claude/settings.local.json`), or managed.